**Worked example: reading a rejected call whose `source` is `"config"` in Claude Code**

Suppose a `claude_code.tool_decision` event from Claude Code's OpenTelemetry export shows these attributes:

```text
tool_name:          Edit
decision:           reject
source:             config
classifier_verdict: no_verdict
```

Taken alone, `"config"` says little. It normally means that the call was decided automatically, with no prompt, and many mechanisms share the value: project settings, allow or deny rules in personal settings, enterprise managed policy, `--allowedTools` or `--disallowedTools`, the permission mode, the auto mode classifier, an earlier session grant in the same interactive CLI session, or an inherently safe tool. On v2.1.336 or later, the list adds a `canUseTool` callback or `--permission-prompt-tool` tool answering with `decisionClassification: "config"`. The event won't name the rule or setting behind a refusal.

A broken prompt request gives the same value. If the Agent SDK's `canUseTool` callback or the `--permission-prompt-tool` tool returns an invalid result, or the input stream closes with the request pending, Claude Code reports `"config"` as well.

The last line narrows the search. `classifier_verdict`, available from v2.1.301, records the auto mode classifier's verdict, or why the call was denied without one, as `"allow"`, `"block"`, `"no_verdict"` or `"unavailable"`. It can also appear on plan mode calls when the classifier reviews commands in plan mode. Here, `"no_verdict"` tells us that the check ran, gave nothing usable, and Claude Code denied the edit. The classifier did not necessarily consider it unsafe.

Had the value been `"unavailable"`, the classifier request would have failed, for example on a rate limit, timeout or connection error, or server-side classifier review would have returned no safety verdict.